**Q: How many ways are there to give Claude Code instructions? I only know about CLAUDE.md.**

A: There are seven, according to Anthropic's article "Steering Claude Code: when to use CLAUDE.md, skills, hooks, and subagents," dated June 18, 2026. They are CLAUDE.md files, rules, skills, subagents, hooks, output styles, and appending the system prompt.

Each method controls three things. The first is when an instruction loads into context. The second is whether it persists through long sessions, which Anthropic calls compaction behavior, meaning what happens to the instruction when Claude Code compacts the conversation. The third is how much authority the instruction carries.